Trying every combination of N configuration options grows exponentially, while joint effects arise where code connects option values. Reading the guards at security enforcement points, where checks execute, and the spots where values of different options meet yields candidates at a cost linear in those points and connections. For this reason, tuple enumeration is forbidden and code-derived candidates are required in the Configuration Interaction Audit, which is stage 3 of the attack-surface-analysis skill in the Claude Security plugin for Claude Code.